**Q: Why does Replay Theater hide its hint and pause for a moment after I press the Replay button, instead of opening the pane straight away?**

The reason is keyboard focus. In Claude Code mods, a pane only takes the keyboard while nothing else holds it. The Replay button sits in the band above the prompt, and when that button is pressed, the band is what holds the keys.

To deal with this, the Replay Theater mod hides the band and waits briefly before it opens the pane. The pane can then take the keyboard, where `n`, `p` and `c` work as its hotkeys for next step, previous step and close. The mod's README lists this among the iterations made while building it.